# Raw Video and Raw Audio Compared in the Zoom Meeting SDK for Linux

The partner-built Zoom plugin in anthropics/knowledge-work-plugins documents two raw data classes in its Linux reference: `YUVRawDataI420` for video and `AudioRawData` for audio.

| | Video | Audio |
|---|---|---|
| Format | YUV420 (I420), contiguous planar, no strides | Uncompressed PCM, 16-bit, little-endian |
| Buffers (`char*`) | `GetYBuffer()`, `GetUBuffer()`, `GetVBuffer()`, `GetAlphaBuffer()` | `GetBuffer()` |
| Length (`uint32_t`) | `GetBufferLen()`, total buffer length | `GetBufferLen()`, in bytes |
| Properties (`uint32_t`) | `GetStreamWidth()`, `GetStreamHeight()` | `GetSampleRate()` in Hz, `GetChannelNum()` |
| Other | `GetRotation()`, an angle as `int` | None listed |

A video frame is split into planes. The Y plane takes `width * height` bytes, and U and V each take `(width/2) * (height/2)` bytes, for `width * height * 1.5` bytes in all. Audio sits in a single buffer. Its sample rate is typically 32000 Hz, and it has either 1 channel (mono) or 2 (stereo).

The reference converts each type with its own FFmpeg command, turning YUV into MP4 and PCM into WAV:

```bash
ffmpeg -video_size 640x360 -pixel_format yuv420p -f rawvideo -i video.yuv -c:v libx264 output.mp4
ffmpeg -f s16le -ar 32000 -ac 1 -i audio.pcm output.wav
```

For one MP4 holding both streams, it supplies the two raw inputs, each with its format flags, and ends the command with `-c:v libx264 -c:a aac -shortest output.mp4`.